Full reach or restricted reach: each person using the preview Files API on a self-hosted Claude Managed Agents server gets one or the other. Restricted reach means the files that the person uploaded plus the files of sessions that the person can read. Full reach means every file on the server. What decides between them is the role. Administrators have full reach, and anyone with the `developer` or `user` role has the restricted kind, so a colleague's upload is out of their reach unless it's a file of a session that they can read.